**Q: If I write instructions for Claude on a single Slack workspace in Claude Tag, they override our organization-wide ones, same as the model setting does. Yes?**

No. The Claude Tag `instructions` setting adds up, while `model` goes to the nearest settings level that sets it. For `instructions`, the text of every settings level that sets it is joined, broadest first, so narrower text follows the broader text without replacing it. You can check the contributors through the `anthropic_beta_claude_tag_slack_workspaces` data source in the Anthropic Terraform provider (public beta). Its `sources.instructions` attribute lists every settings level that contributes text, broadest first, in the order the text is joined, and is empty when none does.